To speed up a genealogy agent, a developer plans to let its scripts send batches of old letters to Claude on their own, using a Claude key kept in the agent's secret store. Since the script sees only a placeholder, it seems harmless.

Claude Managed Agents (beta) guidance is firm here: do not give the agent a Claude API key or Claude API access token, even in a vault. Hiding the value does not stop its use. Sandbox code can call the Claude API directly and do whatever the credential allows, including starting or deleting sessions and using web search and web fetch. Those calls escape the agent's tool settings, its approvals, and its budget. In an environment with `limited` networking, such calls are possible only when `allowed_hosts` lets the sandbox reach `api.anthropic.com`, so that list is worth checking for an entry covering that host.